**What Claude Code switches off when requests leave the first-party API**

Pointing the Claude Code CLI at Amazon Bedrock, or setting `ANTHROPIC_BASE_URL` to a custom address, sends model requests somewhere other than Anthropic's first-party API. Those two are examples, and the same rule covers every endpoint that isn't the first-party one. In each of these cases the CLI changes one of its own behaviors in response to the destination: it turns off error reporting.